Amara teaches biology and has put a cell diagram in a Claude Docs handout. One of her students is blind, and she wants the picture to carry a written description. She edits by keyboard.

The feature she needs is alt text, a description of an image for people who can't see it. Amara moves the cursor onto the image with the arrow keys to select it, and then presses Cmd+F6 (Ctrl+F6 on Windows) to reach its buttons. She moves to "More actions" with the Left arrow or Right arrow and presses Return (Enter on Windows). In the menu, the Down arrow or Up arrow takes her to "Edit alt text," and Return opens it. She types the description and presses Return to save or Escape to cancel.

She shouldn't type while the image itself is merely selected, because that replaces it; Cmd+Z (Ctrl+Z) brings it back.